`origin` on `ResultMessage` gives the origin of the user message that triggered the turn. It requires Python Agent SDK 0.2.137 or later. In streaming input mode it shows whether your own prompt started the turn: the value is `None` or `{"kind": "human"}` for your prompt, and `origin["kind"]` is `"task-notification"` for a background-task notification. Don't suppress a result on `kind` alone. The result of a task-notification turn can also hold Claude's answer to a message you sent while that turn ran tools.